Month-end at a landscaping firm brings the same question to its bookkeeping assistant: who among the 20 employees went over budget? Today the assistant makes 20 separate model round trips, and thousands of expense line items pile into Claude's context along the way.

Programmatic tool calling on the Claude API changes the shape of this job. Claude writes one script that runs in a code execution container, performs all 20 lookups, filters the results and returns only the employees who exceeded their limits. What Claude has to reason over shrinks from hundreds of kilobytes to a few lines.

The developer adds the code execution tool at version `code_execution_20260120` or later, marks the expense tool with `"allowed_callers": ["code_execution_20260120"]`, and uses a supported model such as `claude-sonnet-5-6`. The bookkeeping app still provides the result of each lookup.